`inference_hooks_request_denied` is the compliance activity recorded in the Activity Feed for every Inference hooks denial. Inference hooks, offered only to Claude Enterprise organizations, send governed requests to an AI security server that replies with an allow or deny verdict. Each activity of this type carries the `reference_id` that the server returned with its verdict, which connects the feed entry to the server's own decision.